Tomás, a data analyst, hasn't updated Claude Code in a long while. After he connects a new MCP server, which adds tools to his sessions, each prompt fails the same way, however he rephrases it:

```text
API Error: 400 ... tools.N.custom.input_schema: JSON schema is invalid
```

Rewording can't help, because the API is rejecting a tool's parameter schema rather than his prompt. The repetition points to his version. Before v2.1.300, Claude Code didn't retry the request without the rejected tool's parameters, so the error came back on every request that included the tool.

On a version earlier than v2.1.300, the first step is to update from the shell:

```bash
claude update
```

The tool's schema is still invalid afterward. Tomás can also remove or disable the server that declares it, or ask its maintainer to fix the tool's `input_schema`.